**Chain-of-thought prompting for Text to SQL**

Chain-of-thought prompting encourages the model to break a complex problem into steps. The Claude Cookbook guide "Text to SQL with Claude" (September 23, 2024) applies it to converting natural language questions into SQL, using `claude-sonnet-5-5` through the Anthropic Python SDK. According to the guide, the technique can help with more complex queries: those that require multiple operations, and those that need careful consideration of the database schema. The guide introduces it after few-shot examples and builds it into the prompt with XML tags.